**Freeing a worker held by endless keepalives**

One worker in a Claude API eval has held the same case far longer than the rest. Its streaming connection is hung but keeps emitting keepalives, which is enough to defeat any timer that watches for inactivity. Getting the slot back requires a limit that ignores stream liveness and counts total elapsed time for the case. Once it trips, the harness must not record a score of zero; the attempt is logged in the `errors.jsonl` sidecar as a timeout. That limit is the hard per-case wall-clock ceiling.